**What's the Docker Compose command to renew a Claude Enterprise MCP tunnel's server certificate manually, and how can I tell it worked?**

When the setup component issues the certificate, run this in the deployment directory on the first host:

```bash
docker compose run --rm -T setup renew-cert --output=dir:/data --renew-before=720h
```

The log tells you the outcome. `certificate renewal completed successfully` means the renewal went through. If the current certificate is still good for more than 30 days, you get `not yet due for renewal; skipping` instead. A Helm install logs these same two messages from its renewal Job. Don't run the command on an added host that copies its certificate from the first host.